**Calendar handling and natural language conditions on an agent platform**

Calendar handling and natural language conditions were two areas in which other models struggled during one company's agent work, and both became strengths of Claude there, according to an Anthropic case study. The same team judged Claude particularly strong with deeply nested data structures requiring nuanced reasoning. These findings belong to Lindy, the AI automation platform that made Claude Sonnet 3.5 the default model for its agents.